# Reading a Claude Opus 5.6 response, block by block

A Messages API response carries a list of content blocks, each labeled with a `type`. On Claude Opus 4.8, 4.7, 4.6, 4.5 and 4.1, thinking is off unless the request asks for it. Claude Opus 5.6 has thinking on for all requests, so `thinking` blocks may lead any response.

The first consequence is that position says nothing about content. This Python loop finds the text wherever it sits:

```python
for block in response.content:
    if block.type == "text":
        print(block.text)
```

The shortcut `content[0].text` breaks on Claude Opus 5.6. Streaming code has the same weakness when its handler treats the first block as text, and the remedy is identical: branch on `type`.

The second consequence concerns what an agent says between tool calls. Claude Opus 5.6 sorts that text by length. A remark of a sentence or two is delivered in a `text` block, and the loop above prints it. Anything longer is a progress update. Progress updates are hidden together with the model's reasoning, since `thinking` blocks come back empty by default.

Setting the `display` field of `thinking` (for example to `"summarized"`) returns summaries in those blocks. An interface should then walk the blocks in order and render two kinds: every `text` block, and every `thinking` block that isn't empty. The summaries are meant for display and nothing else, because they do not reproduce the model's original wording. An application can also prompt Claude Opus 5.6 to give progress updates.